# How Hookify Represents a Rule

Hookify is a plugin in the `plugins` folder of Anthropic's claude-plugins-official repository on GitHub. It builds custom hooks that prevent unwanted behaviors, working either from explicit instructions or from an analysis of conversation patterns. Users do not edit complex `hooks.json` files or write code. They describe the behavior, and the rule is stored as a lightweight markdown file.

Each file has two parts. The YAML frontmatter, the block between the `---` lines, defines the patterns to watch for. The markdown body below it is the message shown when those patterns match.

A simple rule checks one pattern using five fields: `name`, `enabled`, `event`, `pattern` and `action`.

```markdown
---
name: block-dangerous-rm
enabled: true
event: bash
pattern: rm\s+-rf
action: block
---

⚠️ **Dangerous rm command detected!**
```

An advanced rule uses a `conditions` list, where every entry names a `field`, an `operator` and a `pattern`. It triggers only when all of its conditions match.

```markdown
---
name: warn-sensitive-files
enabled: true
event: file
action: warn
conditions:
  - field: file_path
    operator: regex_match
    pattern: \.env$|credentials|secrets
  - field: new_text
    operator: contains
    pattern: KEY
---

🔐 **Sensitive file edit detected!**
```

In this second rule, a matching file path is not enough by itself; the new text must also contain `KEY`.

The `event` field decides when a rule is checked, and it takes one of five values. `bash` covers Bash tool commands, and `file` covers the Edit, Write and MultiEdit tools. `stop` fires when Claude wants to stop, which suits completion checks. `prompt` fires when the user submits a prompt, and `all` fires on every event.